**Setting `env` in TypeScript wiped my other environment variables**

*I added `env: { CLAUDE_CODE_ENABLE_TODO_TOOLS: "1" }` to my TypeScript Agent SDK options, assuming it adds to the environment the way my Python script does. Now variables I relied on are missing. Bug?*

That's expected behavior, and the two Claude Agent SDK languages differ here. In TypeScript, `env` becomes the entire environment of the subprocess, so anything you don't pass is dropped. Spread `process.env` first to carry the inherited variables along:

```typescript
options: { env: { ...process.env, CLAUDE_CODE_ENABLE_TODO_TOOLS: "1" } }
```

Python works the way you assumed: the values in `env` are layered over the inherited environment, so `env={"CLAUDE_CODE_ENABLE_TODO_TOOLS": "1"}` is complete as written. In both languages this variable opts the session in to the task-tracking tools.